**Does a long wait on an async tool affect prompt caching?**

It can. With async tools in the Claude API, on models that support them, Claude calls the `wait` tool and your application may hold that call, leaving it unanswered until a slow tool has something to report. If the hold goes on longer than the prompt cache's lifetime, you lose the cache.

Keep that in mind when picking limits. The hold ends no later than the smaller of `max_wait_seconds`, which you set on the wait tool, and `timeout_seconds`, which Claude may set on the call, and your application applies that limit. A limit covers just one wait, since Claude can call `wait` again.